**Hi, I'm new to this API. How would I find out whether anybody downloaded our member list, and does the log include the file?**

Query the Compliance API's activity feed at `GET /v1/compliance/activities` for the type `org_members_exported`. A record of that type means the organization's list of members was exported as a CSV file. The file isn't part of it, and neither is any export-specific detail such as a row count. You get only the common fields, namely `type`, `actor`, `id`, `created_at`, `organization_id` and `organization_uuid`, which tell you who ran the export and which organization it concerned.

```
GET /v1/compliance/activities?activity_types[]=org_members_exported
```